**Ending Claude apps gateway sessions locally and on the server**

An operator who needs to force Claude Code sessions out on the server side of a Claude apps gateway uses JWT secret rotation. A developer's own sign-out does not accomplish that with the gateway server shipped in the `claude` binary, because that server advertises no `revocation_endpoint`; the effect is limited to the developer's machine, where the gateway credential is deleted. The command for that local sign-out is:

```
/logout
```